**Choosing an idempotency key for Inference hooks deliveries**

To key its work on a single delivery, an AI security server (the verdict service behind Inference hooks, available only on Claude Enterprise) needs a value unique to that delivery. Anthropic supplies one in two places: a request header and the `request_id` field of the body. Reading the header takes care, because proxies are free to re-case the lowercase names Anthropic uses. Python code can normalize them first:

```python
{name.lower(): value for name, value in headers.items()}
```

The entry to read from that dictionary is `webhook-id`.